A translation agency uses Claude on Microsoft Foundry. It would like to hand over a whole product catalog as one bulk job, and to let Claude reach the glossary server that its other tools already query over MCP.

Only the second wish works on Foundry. The MCP connector is available there in beta, as are message threads (beta header `message-threads-2026-08-12`); Amazon Bedrock and Vertex AI offer neither. Server-side `fallbacks` with a thread are documented for the Claude API only.

The bulk job calls for Message Batches, which Foundry does not support, so it goes to the first-party Claude API or gets handled another way. Foundry's other gaps are the advisor tool, Managed Agents, self-hosted sandboxes, `inference_geo` data residency, OpenTelemetry API spans (destinations) and the Models API.